A game studio's character-dialogue service lost Anthropic's write access to its Amazon S3 bucket on Friday evening. The developer on call asks how long the unwritten data can still be rescued, hoping to leave it until Monday.

The bucket is customer-owned storage for Enterprise Frontier Safeguards (EFS, beta), and the data at stake is Sealed Safety Data. On Claude Platform, Anthropic deletes whatever it hasn't recovered about 72 hours after that data was sent. Data sent on Friday evening reaches that point around Monday evening, and Anthropic's recovery runs only after the bucket is restored, with no guarantee of success. On Claude Platform on AWS, the window can be shorter than that, so the Anthropic account team should hear about a failure as soon as it is noticed. The developer should start the repair right away.